Enrollment is doubling at an online chess school whose coach bot explains students' mistakes using the Claude API. The lead developer believes that the ceilings the school started with are permanent, and she is sketching a waiting list that would hold new students back.

That belief is wrong. Claude API limits are grouped into usage tiers, each with spend limits (maximum monthly cost) and rate limits (requests per minute and tokens per minute). An organization's tier is not fixed: it can move to a higher tier over time. The organization can also request higher limits, as described under Requesting higher limits.

Before building the waiting list, she should check the school's present numbers in the Claude Console at `https://platform.claude.com/spending/rate-limits` and `https://platform.claude.com/spending/spend-limits`, compare them with expected enrollment, and ask for more if they fall short.